Hand-written CSS media queries, the rules that change styles at chosen viewport widths, give a developer precise control over how a layout behaves at each of those widths. Anthropic's article "Build responsive web layouts" (October 10, 2025) pairs that benefit with a maintenance cost: the developer ends up keeping duplicate or overridden styles, and these become difficult to track across large stylesheets.